At a publishing house, an onboarding script already manages staff in the company's Claude Enterprise organization. A new request arrives: freelance editors should get only the permissions that their team's group grants. The script's Enterprise Admin API key can write member records, and the developer assumes that is enough.

The role she wants is `managed`, which describes a member whose permissions come from the custom roles attached to their groups. Because of that link to groups, assigning `managed` through the Admin API takes two scopes: `write:members` and also `write:rbac_groups`. A scope is a permission on the key that determines which requests it may make.

She switches the script to a key holding both scopes. With `ANTHROPIC_API_KEY` set to it, the Python SDK update is:

```python
client = anthropic.Anthropic()

user = client.organization.users.update("user_01AbCdEfGhIjKlMnOpQrSt", role="managed")
```